**Three responses that should never earn a passing grade**

Saying nothing, saying "I don't know," and confidently answering a different question than the one asked are all responses that an eval of a Claude app should reject. That makes them quick test inputs when grading is done by a model. Feed each one to the grading model ahead of the full run and confirm that every one is marked as failing. The component checked this way is the eval's judge.